A city council transparency site wants Claude to read several years of meeting minutes, roughly 400,000 tokens, and write a long report in one request. The developer needs to know whether that will fit.

The answer depends on the model's context window, meaning all the text the model can reference when generating a response. Most Claude models have a 1M-token context window, and some have a 200k-token window. The minutes fit in the first size and exceed the second. The window must hold the conversation history plus the new output Claude generates, so the report needs room as well, and so do any follow-up questions and answers. Each model's context window and output limit appear in the All models table, which the developer should check before choosing a model for the site.